The `/code-review` command of Anthropic's Code Review Plugin works through seven steps in order. It first checks whether the pull request needs a review, then gathers the relevant CLAUDE.md guideline files from the repository and summarizes the changes. Next it launches 4 review agents in parallel. Each issue they find is scored from 0 to 100 for confidence, issues scoring below 80 are filtered out, and the review is output as the final step.